Following an old blog tutorial, a student builds a tram-timetable assistant that lets Claude query a transit agency's remote tool server. The tutorial's request carries a dated version string ending in `2025-04-04`, and she wonders whether to copy it.

She should not start new work on it. That string, `mcp-client-2025-04-04`, names the previous version of the MCP connector, and that version is deprecated. The MCP connector is the Claude Platform feature that connects the Messages API to remote Model Context Protocol (MCP) servers without a separate client.

The connector's status is beta, and its feature metadata gives the beta header as `mcp-client-2026-11-21`. She may also meet a third string: Anthropic's basic Python example passes `betas=["mcp-client-2025-11-20"]` to `client.beta.messages.create`. Her request should define the transit server in `mcp_servers` and reference it from an `mcp_toolset` entry in `tools`.